**Q: I keep seeing "Azure Skills" mentioned alongside Claude. Is that a training course, or something I actually install?**

Azure Skills is something you install. It is a plugin with its own listing in the Claude plugin marketplace, at claude.com/marketplace/plugins/azure-skills. The listing describes it as a "Microsoft Azure MCP integration for cloud resource management, deployments, and Azure services." That description names three areas of coverage. The first is managing cloud resources, the second is handling deployments, and the third is working with Azure services. The word "Skills" in the name does not refer to lessons for people: the product is an MCP integration aimed at Microsoft's Azure cloud.